`registry.npmjs.org`, `registry.yarnpkg.com` and `crates.io` are download-only hosts in a Claude Cowork task that can reach them. Package installs and `npm audit` work, while publishing, unpublishing and account changes are blocked. The block is lifted when **Which sites to allow** is **Any website** (individual plans) or **Domain allowlist** is **All domains** (Team and Enterprise), and in deployments of Claude Desktop with the organization's own model provider. These limits aren't a security boundary, so don't depend on them alone to keep data inside the virtual machine.